**The numbers 5, 200 and 2000 in Salesforce queries**

Five levels is the depth allowed both for traversing parent relationships and for nesting child subqueries, though nesting was held to 1 on older API versions. Two hundred is the highest `LIMIT` on a query that expands fields with `FIELDS(ALL)` or `FIELDS(CUSTOM)`. Two thousand is the largest permitted `OFFSET`. Anthropic's salesforce-api skill, in the anthropics/claude-tag-plugins repository, lists these as hard limits of SOQL, the Salesforce query language.